A tool use request on the Claude API, meaning a request in which Claude may call functions, is billed on input tokens, on output tokens and, in some cases, on usage. The input count is the total number of tokens sent to the model, and it includes the contents of the `tools` parameter. The output count covers the tokens that Claude generates. Usage-based pricing applies only when server-side tools, those that Anthropic runs on its infrastructure, are involved.